**A PHP stream that arrives all at once**

Symptom: after a custom Guzzle client is added to a `createStream()` request, Claude's output shows up only when the full response is in, and the timeout seems to apply to the stream's total length. In the Claude API PHP SDK both behaviors point to the same omission. The client given as `'streamingTransporter'` was built without `'stream' => true`. Adding that setting corrects it (`GuzzleClient` is `GuzzleHttp\Client`):

```php
'streamingTransporter' => new GuzzleClient(['timeout' => 5.0, 'stream' => true])
```